A moving company's dispatcher tool relies on an agent to draft tomorrow's truck assignments each evening. The job failed with `vault_not_found_error`, the developer pointed it at the correct vault, and the following evening still brought no assignments.

One step is missing. The job is a scheduled deployment in Claude Managed Agents (beta), which bundles an agent, an environment, optional resources such as vaults, and a cron schedule. When a trigger hits an unrecoverable error like `environment_archived_error`, `vault_archived_error` or `vault_not_found_error`, it records a failed run and pauses the deployment.

Recovery has two parts. First remove the cause, either by fixing the referenced resource or by updating the deployment to use another one. Then unpause, here in Python, where the SDK supplies the `managed-agents-2026-04-01` header:

```python
client.beta.deployments.unpause(deployment.id)
```

The schedule resumes at the next occurrence, and the missed evenings are not backfilled.